A clinic student who has not yet worked out a due date can type `[VERIFY]`, and the entry is saved as `due: [VERIFY]` with no plausibility check. Once a real date is supplied, it gets only a rough comparison with typical ranges, called the sanity band, which exists to catch gross mistakes and is no alternative to computing against the rule. The date math remains the job of student and supervisor. These are the instructions Claude follows under the `deadlines` skill of Anthropic's legal-clinic plugin (claude-for-legal repository), which does not compute or verify dates.